Two Mythos models (5.1 and 5), two Fable models (5.1 and 5), two Sonnet models (5.5 and 5), three Opus models (5.5, 5 and 4.8) and Claude Haiku 5.5 add up to 10 Claude models. An agent that browses the web or controls a desktop through the Python or TypeScript SDK's browser and computer use toolsets can pick among exactly these, in beta over the Messages API, when it runs on Amazon Bedrock.